**Q: Could you show me a Python pattern for running a tool Claude asked for and handing any error back to it, without crashing my Messages API loop?**

Wrap the handler call in `try`/`except`. Here `call` is one `tool_use` block from Claude's response:

```python
result = {"type": "tool_result", "tool_use_id": call.id}
try:
    result["content"] = HANDLERS[call.name](**call.input)
except Exception as exc:
    result["content"] = f"{call.name} failed: {exc}"
    result["is_error"] = True
```

`HANDLERS` is a dict from tool names to the Python functions that do each tool's work, and each function returns a string. On failure, the result carries the error text plus `is_error` set to true, so the loop continues. A good error message says what went wrong and what Claude should try next.